# Filters and Threads in the Zoom Mail API

The Zoom plugin, a partner-built Claude plugin in the GitHub repository anthropics/knowledge-work-plugins, includes a rest-api skill whose Zoom Mail API reference inventories the product's endpoints. The reference mirrors the official Zoom API Hub OpenAPI document and groups operations by tag. Each operation has an HTTP method, a path relative to the base URL `https://api.zoom.us/v2`, and an operation ID, which is the short name that identifies it.

The Settings.Filters tag covers a mailbox's email filters and holds four operations: list, create, get and delete. All four live under `/emails/mailboxes/{email}/settings/filters`. The reference lists no operation for updating a filter.

Two of the four act on the collection path itself. A `GET` request to `/emails/mailboxes/{email}/settings/filters` returns the list of email filters under the operation ID `list_email_filters`, while a `POST` to the same path creates a filter under `create_email_filter`. The other two act on one filter, identified by appending its ID to form `/emails/mailboxes/{email}/settings/filters/{filterId}`. At that address, `GET` retrieves the filter (`get_email_filter`) and `DELETE` removes it (`delete_email_filter`).

The Threads tag is larger. It has six operations under `/emails/mailboxes/{email}/threads`, which list, get, delete, update (through a `modify` path), trash and untrash email threads. Together the two tags account for ten of the 41 endpoint operations in the Mail inventory.

According to the reference, scope names are defined per operation and are often granular, so the exact scopes should be checked on the API Hub operation page before implementation.